**Where `anthropic.advisor` appears in thread events**

`anthropic.advisor` is a reserved name in Claude Managed Agents (beta) that marks advisor consultations. It shows up in two places: as `agent_name` on the advisor thread's lifecycle events, such as `session.thread_created`, and as `from_agent_name` on the event that delivers the advice. Consultations have no event types of their own; they emit the same thread events that other session threads emit.